**Entering text and triple-clicking with the Claude computer toolset**

Three clicks of the left mouse button, either at a given (x, y) pixel coordinate or wherever the cursor currently sits when `coordinate` is left out, are what the Claude Messages API's computer toolset performs through `triple_click`, whose input is `ComputerTripleClickInput`. Entering a string on the keyboard is a separate job, handled by the `type` action. Its input, `ComputerTypeInput`, carries the characters in this field:

```
text: string
```